**Briefing: Zoom MCP transport, topology and availability**

*Subject.* What the `zoom-general` skill records about Zoom's hosted MCP (Model Context Protocol) access. The skill is the cross-product reference inside the partner-built Zoom plugin for Claude, kept in the `anthropics/knowledge-work-plugins` repository.

*Status.* The skill describes Zoom-hosted MCP access as evolving. It reports that Zoom's docs indicate a model in which Zoom exposes product-scoped MCP servers, and it offers Meetings, Team Chat and Whiteboard as examples of such products.

*Entry points.* Within the plugin, the skill `zoom-mcp` is the parent entry point for MCP work. Requests that are specific to Whiteboard MCP are sent to `zoom-mcp/whiteboard`.

*Order of preference.* Two conditions decide whether an MCP product surface comes first: the request has to be product-specific, and MCP coverage has to exist. With both met, the request is routed to that MCP surface. Otherwise the plugin's REST or SDK skills handle it as a deterministic implementation.

*Transport.* According to the skill, the MCP remote server works over Streamable HTTP/SSE. This path is meant for cases where the target client or agent supports MCP transports, and the skill names Claude and VS Code as examples.

*Topology.* Zoom MCP endpoints are shared at instance/cluster level, the skill states. For that reason it tells Claude not to design per-tenant custom MCP endpoint provisioning, meaning a scheme in which each tenant is given a custom endpoint of its own.